A deployment bot written in Go posts a chat prompt when its agent wants to run a tool, and an engineer clicks "approve". The developer's next question is how to get that click back to the Claude Managed Agents session and attach it to the right call.

The answer travels as an event, through the same `client.Beta.Sessions.Events.Send` method (Go SDK, beta namespace) that carries user messages. The variant is `OfUserToolConfirmation`. Its `ToolUseID` is the ID of the streamed event whose permission evaluated to `ask`, the value that marks a call paused for a decision:

```go
// current is the streamed event whose EvaluatedPermission was ask
result := anthropic.BetaManagedAgentsUserToolConfirmationEventParamsResultAllow
if _, err := client.Beta.Sessions.Events.Send(ctx, session.ID, anthropic.BetaSessionEventSendParams{
    Events: []anthropic.BetaManagedAgentsEventParamsUnion{{
        OfUserToolConfirmation: &anthropic.BetaManagedAgentsUserToolConfirmationEventParams{
            ToolUseID: current.ID,
            Result:    result,
        },
    }},
}); err != nil {
    panic(err)
}
```

The bot therefore keeps `current.ID` with each chat prompt, so the click can be matched to its call.